**Watch monitors and alerts (Claude Tag use case)**

"Watch monitors and alerts" is the Claude Tag use case for on-call and SRE teams. Claude Tag is Claude in Slack, invoked by mentioning `@Claude`. Claude checks dashboards on a schedule and investigates alerts before anyone asks it to. The channel needs a monitoring connection, which is a tool that an admin links for it: Datadog, Sentry or PagerDuty.